Hands-on practice with a language model is how learners apply the lessons, so getting access to one is a first step before the exercises. This requirement belongs to Claude Academy's course "AI Fluency: Framework & Foundations". Its first lesson allots 5-10 minutes to the setup, which can mean creating a free Claude account or using another AI chatbot.